**Q: Claude Code finishes something I asked for and I always just type the next message. Are there other moves I should be considering?**

Anthropic's April 15, 2026 guide to Claude Code session management treats every turn as a branching point with five options:

- **Continue:** send another message in the same session.
- **`/rewind` (Esc Esc):** jump back to a previous message and retry from there.
- **`/clear`:** start a new session, usually with a brief distilled from what you just learned.
- **Compact:** summarize the session so far and keep going on top of that summary.
- **Subagents:** hand the next chunk of work to an agent with its own clean context and pull back only its result.

The guide calls continuing the most natural course and says the other four exist to help manage context.